Excel features in a spreadsheet that the Claude app creates can be requested by name. Claude can add heat maps, frozen panes, data bars, dropdown filters, conditional formatting, clickable links, cell comments, formulas, charts and more. A short phrase in the prompt is enough, for example "add heat maps to show patterns" or "include dropdown menus for filtering". Naming the feature ensures that the file includes the functionality the user wants.